A user of a small chat app types, "What open pull requests are there across all my repositories?" The freelancer who built the app realizes that Claude has no way to look this up, because nothing in the app reaches GitHub. To answer the question, Claude needs tools that access GitHub's API.

She could implement those tools from scratch, but Model Context Protocol (MCP) offers a shorter route. An MCP Server for GitHub wraps a large amount of GitHub functionality and exposes it as a standardized set of tools. The freelancer connects her application to that MCP Server instead of building each GitHub tool herself. Claude then has tools that reach GitHub's API, which is what the user's question about open pull requests requires.